A paralegal drafted a skill, a set of reusable instructions for Claude kept in a SKILL.md file, for building case timelines. She put a careful paragraph about when to use it halfway down the file and kept the summary at the top to five words. She asks whether that layout is right.

According to the `skill-creator` skill, from the skill-creator plugin in anthropics/claude-plugins-official, it isn't. The `description` field is a skill's primary triggering mechanism, the main thing that determines when the skill gets used. It should therefore include both what the skill does and specific contexts for when to use it. The instruction is direct: "All 'when to use' info goes here, not in the body." The paralegal should move her paragraph's content out of the SKILL.md body and into `description`.